**Q: I'm new to the Claude API. If my card is on file, can I send as much traffic as I want, or does Anthropic cap it somehow?**

Your usage is capped in two separate ways. The Claude API enforces rate limits, which restrict how many requests and tokens you can send per minute, and spend limits, which restrict how much your API usage can cost in a month. Anthropic applies both kinds of limit for two reasons: to prevent misuse and to manage capacity. When you plan an integration, account for both, since one governs short-term throughput and the other governs monthly cost.